# Case study: tuning built-in mods on a new Claude Code install

An engineer on macOS, signed in with a claude.ai subscription on a Team plan, spends a first afternoon with Claude Code. Three things she notices trace back to built-in mods, which are Claude Code features implemented as plugins with hooks.

**The repository's instructions were already loaded.** Her project has an `AGENTS.md` file. The `cc-plugin-agents-md` mod loads that file as project instructions, in every session except the ones that can't read `AGENTS.md`. She wants this and leaves it on. Had she not, she could have disabled the mod in `/plugin` or chosen which instruction files load.

**A chart appeared that she hadn't requested.** An MCP server, an external service that gives Claude tools, returned a Prometheus range query result. The `cc-plugin-easel` mod can chart MCP results automatically when they use a supported time-series format like that one, and it also gives Claude a tool for drawing charts. It runs only in sessions that meet its requirements. Those include a claude.ai subscription, macOS or Linux outside WSL, and Claude Code v2.1.321 or later, raised to v2.1.326 or later for Team and Enterprise. She wants charts only on request, so she turns off **Auto charts** in `/config`. Disabling the mod in `/plugin` would have removed the chart tool as well.

**A colleague's screen showed notes that hers didn't.** Those notes come from `cc-plugin-you-should-know`, in which a side agent puts a note above the prompt when it finds something the user might have missed. The mod is off until a user turns it on, and her colleague had done so. She turns it on as a trial, knowing she can disable it again in `/plugin`.